**Reading why the agent loop ended**

A result's `subtype` has only a few values, but the TypeScript Agent SDK also reports a more specific cause for the end of the agent loop. In alphabetical order, the possible causes are `"aborted_streaming"`, `"aborted_tools"`, `"api_error"`, `"background_requested"`, `"blocking_limit"`, `"budget_exhausted"`, `"completed"`, `"hook_stopped"`, `"image_error"`, `"malformed_tool_use_exhausted"`, `"max_turns"`, `"model_error"`, `"prompt_too_long"`, `"rapid_refill_breaker"`, `"stop_hook_prevented"`, `"structured_output_retry_exhausted"`, `"tool_deferred"`, `"tool_deferred_unavailable"` and `"turn_setup_failed"`. The one that applies is found in `terminal_reason` on `SDKResultMessage`.

```typescript
if (message.type === "result") {
  console.log(message.terminal_reason);
}
```